**Runbook: collecting prompt cache evidence from a multi-turn Go service**

*Applies to:* services that use the Claude Go SDK with prompt caching and Claude Opus 5.6 (`claude-opus-5-6`).

*Use when:* someone asks whether a conversation is hitting the prompt cache.

**Step 1. Enable cache diagnostics on every turn.** The `Diagnostics` request field ties a turn to the preceding one through `PreviousMessageID`. It belongs on each request of the conversation, including the opening one.

**Step 2. Send an explicit null on the opening turn.** No earlier message exists yet, and an empty `anthropic.DiagnosticsParam{}` is no substitute, because it sends nothing. Import the SDK's `.../v2/packages/param` package and use `param.Null[string]()`.

```go
params.Diagnostics = anthropic.DiagnosticsParam{PreviousMessageID: param.Null[string]()}
previous, err := client.Messages.New(ctx, params)
if err != nil {
    log.Fatal(err)
}
```

**Step 3. Send the prior message's ID from the second turn onward.** Add the new turn to `params.Messages`, then:

```go
params.Diagnostics = anthropic.DiagnosticsParam{PreviousMessageID: anthropic.String(previous.ID)}
resp, err := client.Messages.New(ctx, params)
if err != nil {
    log.Fatal(err)
}
```

For the third turn, `resp` becomes the new `previous`, and so on down the conversation.

**Step 4. Record the usage counters.** Cache hits are verified with a pair of fields on the response, so log both for each turn:

```go
fmt.Println(resp.ID, resp.Usage.CacheCreationInputTokens, resp.Usage.CacheReadInputTokens)
```

**Step 5. Search the code for `DiagnosticsParam{}`.** Each bare literal marks a request that omits diagnostics. Replace it with the form from step 2 or step 3.